Rosa Ivanov leads a small platform team, and one of her engineers has asked to add a planning plugin he found in the Claude marketplace on claude.com. Before she agrees, she wants two plain answers: who built it, and whether the listing carries any mark from Anthropic.

The plugin is Engineering Spikes. Its marketplace page names the maker as Lex from SigmaStudioz. The same page shows the label "Anthropic verified."

Those two details give Rosa what she asked for. She can note in the team's tooling list that Engineering Spikes comes from Lex from SigmaStudioz and that its Claude marketplace listing, at claude.com/marketplace/plugins/engineering-spikes, is marked "Anthropic verified."